**How do I install the GitHub plugin from within Claude Code? Does it install the moment I hit enter?**

Run the install command with the plugin's name inside your Claude Code session:

```
/plugin install github@claude-plugins-official
```

It does not install instantly. Claude Code first opens the plugin's details, which gives you a chance to review what you are getting and to choose a scope. After that it installs the plugin and prints a short summary. Take the review step seriously, because a plugin, a bundle of things like skills, hooks and MCP server configs, runs code on your machine with your privileges.